**How the bootstrap consent prompt in Claude Desktop grew during August 2026**

Claude Desktop can read managed configuration from MDM (device management through a plist or the registry), from a local file, or remotely from a bootstrap server. Some values that arrive from a bootstrap server pass through a user consent prompt, and four releases in August 2026 shaped it.

Version v1.25927.0 (2026-08-04) introduced the boolean key `trustBootstrapLocalExec`, labeled "Trust bootstrap-delivered local commands" and written in JSON as `bootstrap.trustBootstrapLocalExec`. The same release let a bootstrap server deliver `disableDeepLinkRegistration`, `microsoftAuthBroker`, `userContentRendererUrl`, `inferenceFoundryTenantId`, `inferenceFoundryClientId`, `inferenceCredentialHelper` (with its TTL, timeout, and silent-refresh keys), `inferenceBedrockProfile`, `inferenceBedrockAwsDir`, `inferenceBedrockAwsCliPath`, and `inferenceVertexCredentialsFile`. Those among them that name a local executable were routed through the consent prompt.

Two days later, v1.26832.0 (2026-08-06) renamed the key to `trustBootstrapDelivery`. The previous name was still accepted.

With v1.28929.0 (2026-08-11), the prompt began to cover an `inferenceGatewayBaseUrl` delivered by a bootstrap server. Each user was asked once to allow the address before it took effect, and asked again if it changed. The prompt did not apply when the bootstrap URL came from device management or when `trustBootstrapDelivery` was `true`.

Finally, v1.30096.1 (2026-08-13) applied the same prompt to `inferenceBedrockBaseUrl` and `inferenceVertexBaseUrl`. This affected only users who had entered the bootstrap server URL themselves, in Settings or in a local config file. They were asked once, and again on any change, to allow the Bedrock or Vertex endpoint that the server delivered, and the provider's default endpoint was used until they did. Managed deployments, meaning those with a bootstrap URL set by device management or with `trustBootstrapDelivery: true`, saw no change.